`MessageListResponse` is the object in the Claude Compliance API that represents a single entry in a remote session transcript, as returned by `GET /v1/compliance/apps/sessions/remote/{claude_remote_session_id}/messages`. Its `content` is a discriminated union, meaning that each block is one of a fixed set of distinguishable kinds. The four kinds are `text`, `tool_use`, `tool_result` and `control`.